How can a build pipeline check its own work with a key that can only write? A mobile fitness app team has a release step that puts a version label on a Claude project, and the developer wants the log to show the project's full set of labels afterwards.

The step uses project tags, pairs of a tag key and a value, through the Claude Admin API in beta (header `ce-project-tags-2026-10-09`). Its Admin API key has only the `write:project_tags` scope, and that's enough here. Any request that sets or removes tags returns all of the project's tags:

```text
POST https://api.anthropic.com/v1/organizations/apps/projects/{claude_project_id}/tags
```

The pipeline can print that response without a follow-up read. Whoever issues the key should also know the consequence: `write:project_tags` alone doesn't hide a project's existing tags from the key's holder.